**Watching a Claude Code session's output in a browser**

Claude Code can put the results of a session on an interactive web page that keeps changing as the session continues. It publishes that page to claude.ai under a private URL, you open the URL in your browser, and later updates from the session land on that same page. This kind of page is called an artifact. The feature requires a Pro, Max, Ultra, Team, or Enterprise plan, along with some additional availability requirements.